**Narrowing a workspace's rate limits to one kind of group**

When only one kind of rate-limit group matters, for instance web search, you can have the Claude API filter the listing for you. The kinds available are `"web_search"`, `"token_count"`, `"skills"`, `"model_group"`, `"files"` and `"batch"`. Pass the one you want in the `group_type` query parameter of List Workspace Rate Limits. The parameter is not required, so a request without it is valid.

```
GET /v1/organizations/workspaces/{workspace_id}/rate_limits?group_type=web_search
```